The default for `agent_identity.jwks_uri` is `<issuer>/.well-known/jwks.json`, where `<issuer>` is the URL in `agent_identity.issuer`. On a self-hosted Claude Managed Agents server, this is the address that the issuer's discovery document gives for the key set of agent tokens. Override it, in the settings file or as `CMA_AGENT_IDENTITY__JWKS_URI`, only when the key set is hosted somewhere other than under the issuer URL. `export-issuer` needs the same value.